Two complaints reach an integration specialist on the same morning. One partner's app is refused because its access token expired overnight. Another partner has a fresh, valid token but was never granted permission for the data it requests. The server sends both the same error, and neither partner can tell what to fix.

The fhir-developer-skill in Anthropic's anthropics/healthcare repository separates these two authorization errors for a FHIR API. `401 Unauthorized` applies when the token is missing, expired, revoked or malformed, and the skill cites RFC 6750 for this. `403 Forbidden` applies when the token is valid but its scopes, the permissions that it carries, are insufficient.

The first partner should therefore receive 401, because the token itself is the problem. The second should receive 403, because the token is good and the scopes fall short.